Temper makes an application's state machine explicit, according to Sesh Nalla, VP of engineering at Datadog, the company that built it. With this kernel, he said, "the agent produces a precise description, not arbitrary code." The compilation step takes place outside the large language model (LLM). Nalla compared the arrangement to the way a programmer hands Rust code to the Rust compiler.